Empty thinking text in a Claude API response is the expected default on Opus 4.7 and later, Sonnet 5 and later, Fable 5/5.1/5.2 and Mythos 5/5.1/5.2. Those models omit the text unless the request asks for it, so Python code that prints `block.thinking` shows nothing. Seeing a summary of the thinking requires an opt-in through the `display` setting, added beside the adaptive type:

```python
thinking={"type": "adaptive", "display": "summarized"}
```